Some of what an organization configures in Claude Code, its settings and MCP allowlist among them, could never be touched by a plugin that a person installed until function hooks arrived. With function hooks, each plugin gets a say on each event in chain order, and a person's plugins occupy the middle of three positions: the organization's prepend tier is above them, and the organization's append tier is below their user tier. Keeping those organizational controls beyond the user tier's reach under this arrangement is the reason the built-in sec-default mod exists.